The close-month skill in Anthropic's Small Business plugin lists three follow-ups that Claude can offer after a close. If the forecast flagged a payroll risk, "can I make payroll" runs `/plan-payroll`. "Who owes me money?" runs `invoice-chase` on the accounts receivable that the close just confirmed. "The weekly pack, on schedule" runs `/report-pack` so that the numbers recur.